**I assumed Versine in Claude only handles one-off payments and I'd have to ask again every month. Is that right?**

That's mistaken. Versine's listing on the Claude marketplace names setting up a payment that repeats every month as one of the plugin's uses, and the plugin has six scheduling tools.

Three are named for scheduled settle-ups: `schedule_settle_up`, `list_scheduled_settle_ups` and `pause_scheduled_settle_up`. Three are named for scheduled requests: `schedule_request`, `list_request_schedules` and `stop_request_schedule`. The verbs differ between the two sets, with "pause" used for a scheduled settle-up and "stop" used for a request schedule. Versine's listing also says that every payment is approved by you in the Versine app.